Anthropic's guide "The AI investment firm" states the outcome of using Claude for front-office research and diligence: analysts and deal teams can cover more names and deals. It adds that analysts can search the team's past notes and models. The same outcome statement says that after an earnings release or another company event, Claude updates the model and drafts a first-take note for review before the market opens.